Little changes in Helen's trade from month to month. She supplies uniforms to local schools and clubs, and she worries that a research phase will hold up her prospecting with a long report about nothing.

The grow-pipeline skill in Anthropic's Small Business plugin plans for this. Its Step 1 is a web-research read of the market and competitors, and it ends at a gate where the skill tells Claude to show the owner the read and ask a single question: whether it changes who to target.

If nothing material changed, Claude is to say so in three lines and move on. The skill's reasoning is that a quiet market is a valid answer and does not stall the chain, so Helen's run continues to Step 2, where `lead-finder` builds the list.